Workspace-scoped access is the access model of the Claude Files API. An uploaded file is open to the entire workspace that it was uploaded to, which means that any API key with access to that workspace can reach it. No narrower scope applies: files are not tied to an end user, to a conversation or to a session.